Every new ad on a classifieds marketplace must be dropped into a category such as "bikes" or "baby gear" while the seller waits. The developer prototyped this with Claude Sonnet 5.6, then multiplied $2 input / $10 output per million tokens by the daily volume and went looking for something lighter.

Claude Haiku 5.5 beats Claude Sonnet 5.6 on both price and speed. Its pricing starts from $0.10 input / $0.50 output per million tokens, and its comparative latency (a rating relative to the current lineup) is Fastest, against Fast for Sonnet 5.6.

Two differences deserve a check before switching. The reliable knowledge cutoff of Haiku 5.5, the date through which its knowledge is most extensive and reliable, is June 2026, compared with October 2026 for Sonnet 5.6. Its thinking is also listed as Adaptive, whereas Sonnet 5.6 is listed as Adaptive (always on).